The order in which a Claude Tag Bundle holds its Plugins is preserved when the Claude API reports them, so the first identifier returned belongs to the Plugin that the Bundle holds first. A Bundle with nothing in it yields an empty array. Both behaviors apply to one field of the `BetaClaudeTagBundlePlugins` object returned by the beta Get Bundle Plugins endpoint (`GET /v1/organizations/claude_tag/bundles/{bundle_id}/plugins`), and that field is `plugin_ids`.